**Lab exercise: test a Claude call against a queued reply**

In this exercise you write a small function on the beta Rust SDK for the Claude API (crate `anthropic`) and check it against the SDK's mock, which returns replies that you queue in advance.

Enable the mock for development builds with `cargo add --dev anthropic --features test-util`.

Write the function so that it receives its client. Production code passes the result of `Client::from_env()?` from a `#[tokio::main]` entry point, and the test passes the mock's client.

```rust
use anthropic::Client;
use anthropic::types::messages::{MessageCreateParams, MessageParam};

async fn greet(client: Client) -> anthropic::Result<()> {
    let params = MessageCreateParams::new(
        "claude-opus-5-6",
        [MessageParam::user("Say hello.")],
        16000,
    )
    .system("Be brief.");
    let message = client.messages().create(&params).await?;
    println!("{}", message.text());
    Ok(())
}
```

The three constructor arguments are model, messages and `max_tokens`. The system prompt is optional, so it goes through a setter named after the field. Writing the params as a struct literal would fail to compile, and types that have several required fields use `builder()` and `build()`.

Inside an async test, set up the mock:

```rust
let api = anthropic::transport::mock::MockHttpClient::new();
api.push_message(Message::mock("Hi"));
greet(api.client()).await?;
```

**Extension task.** Give the function a second turn with `params.add_message(message).add_message(MessageParam::user("..."))`, and queue another mock reply for it. Add a guard in front of the first `add_message`, because replies that are empty, refused, or cut off in a tool call should not be appended to the conversation.